How much extra does it cost to keep traffic in one part of the world? The maker of a hiking-trail guide asks this while pricing Claude Opus 4.5 on Amazon Bedrock and on Claude Models on Google Cloud (Google managed).

The premium is 10 percent. Starting with Claude Sonnet 4.5, Claude Haiku 4.5, and Claude Opus 4.5, regional and multi-region endpoints on these two platforms cost that much more than global endpoints. If a month of the guide's usage came to $200 on a global endpoint, the same usage would come to $220 on a regional or multi-region one. For Opus 4.5, Bedrock's non-global type is regional, and Google's platform offers multi-region as well as regional.

The first-party Claude API is a separate case. It is global by default, and it has data residency options with their own pricing.